**Does existing client configuration survive the Claude Python SDK 1.x upgrade?**

Settings given as simple numbers, such as `timeout=30.0` or `max_retries=3`, work in 1.x of Anthropic's Python SDK just as they did in 0.x. Attention is needed only where an object from the `httpx` library crosses the SDK boundary, either going in as configuration or coming back out. The reason is that `anthropic` 1.x moved its HTTP layer to `httpx2`, a maintained fork that keeps the classes, behaviour and API of `httpx` but is a separate package.